Kofi maintains an open-source collection of Claude Code skills. He wants his users to stay on a known release until he declares a new one, and he wants credit for the work without publishing his email address.

Two fields in `plugin.json`, the manifest of a Claude Code plugin, cover this. The `version` field is optional, and setting it keeps users on that version until Kofi changes it. The `author` field says who to credit. Inside it, `name` is required, whereas `email` and `url` are optional, so he can omit the address.

```json
{
  "name": "kofi-skills",
  "version": "1.0.0",
  "author": {
    "name": "Kofi Mensah"
  }
}
```

With `version` set to `1.0.0`, his users remain on that version until he edits the value.